**Analyzing 20 pages of sales records with Claude**

Suppose a prompt asks Claude to analyze 20 pages of sales records, with the request and the records running together as one stretch of text. Unclear boundaries like this can make the author's intent hard for Claude to parse, and the model might not reliably distinguish what it is being told to do from the material it should examine. The fix is to enclose the records in XML tags, angle-bracket markers that open and close around the data, which gives each part of the prompt a clear edge.